Luca, a game tester, has a screenshot of a rendering glitch and wants to add it to a Jira Cloud ticket from the command line rather than through the browser.

The jira-api skill in Anthropic's claude-tag-plugins repository documents the upload as `POST /rest/api/3/issue/{keyOrId}/attachments`. The request is `multipart/form-data`, and the form field must be named `file`. One header is required: `X-Atlassian-Token: no-check`, which disables the XSRF (cross-site request forgery) check.

With `${JIRA_BASE}` set to his site's URL, he sends the image on standard input under a plain name he types himself, along with its type:

```
curl -u "email:api_token" \
  -F "file=@-;filename=screenshot.png;type=image/png" \
  -H "X-Atlassian-Token: no-check" \
  "${JIRA_BASE}/rest/api/3/issue/PROJ-99/attachments" < path.png
```